Priya leads a small platform team and is browsing for add-ons that could help her coding agents see more than the repository in front of them. She wants something that describes itself plainly, so she can decide whether it is worth a closer look. One entry on the Claude marketplace fits: the Unblocked plugin, at claude.com/marketplace/plugins/unblocked. Its tagline reads "Bring full context to every agent and AI tools," and its listing calls Unblocked "the context layer for agentic software development." Agentic development here means work in which coding agents carry out tasks, and the context layer is what supplies those agents with information from across a team's systems. The listing page has an "Add to Claude" link, which opens in a new tab.